**`BetaFileMetadata`: the response of Upload File**

`BetaFileMetadata` is the object that the Claude API returns from the beta Upload File method, `POST /v1/files`. It describes the uploaded file. The example 200 response has nine top-level fields, and one of them, `scope`, is an object with its own `id` and `type`:

```json
{
  "id": "file_011CNha8iCJcU1wXNR6q4V8w",
  "created_at": "2025-04-15T18:37:24.100435Z",
  "filename": "document.pdf",
  "mime_type": "application/pdf",
  "size_bytes": 102400,
  "type": "file",
  "downloadable": false,
  "expires_at": "2025-05-15T18:37:24.100435Z",
  "scope": {
    "id": "id",
    "type": "session"
  }
}
```